Amara added three variables to her Anthropic-hosted Claude Code cloud environment: `LOG_LEVEL`, one beginning with `OTEL_`, and `ANTHROPIC_API_KEY`. When Claude runs her test script in a cloud session, only the first shows up, and she suspects the save failed.

The save worked. A cloud session reads its environment's values into ordinary environment variables that Claude's commands can read, which is why `LOG_LEVEL` arrives. Some values are exceptions, and she hit two of them. Claude Code keeps `OTEL_*` variables for its own telemetry export. An Anthropic-hosted environment also keeps model provider credentials, with `ANTHROPIC_API_KEY` as an example, away from commands. These two are examples and not a complete list, so her scripts shouldn't count on reading either kind of value there.